Tier advancement is the process by which a Model Context Protocol (MCP) SDK moves to a higher tier. The maintainers first self-assess the SDK against the tier requirements. They then open an issue with supporting evidence in the modelcontextprotocol/modelcontextprotocol repository on GitHub, pass the conformance threshold for the requested tier on the latest stable release, and obtain approval from the SDK Working Group. That group makes the final tier assignment and records the decision with its rationale, as set out in its charter.